The Claude API and Console are paid for separately from Claude subscriptions. A person who already has a paid Claude subscription still has to pay separately to use them, and this holds for the Pro, Max, Team, and Enterprise plans alike. The Claude Console / API is one of Claude's five interfaces, next to Chat (claude.ai), Claude for iOS, Claude for Android, and Claude Desktop.